The `event_deltas[]` query parameter in Claude Managed Agents (beta) turns on live text previews for one stream connection. It is not a session setting, so each connection has to pass it. When a stream delivers buffered events, such as `agent.message`, without any `event_start` or `event_delta`, there are two explanations. Either the connection you're reading didn't opt in, or the turn never touched the thread that this connection is streaming.